No setup is needed for Claude Haiku 4.5 or Claude Sonnet 4.5 (retired on Anthropic-operated platforms) to learn how large their context window is. The Claude API tells them on each request, and the developer adds nothing to the prompt. Other models are not told this way; for an explicit budget, task budgets exist in beta on models that support them. For the two context-aware models, the information arrives in the system prompt as this injected tag:

```xml
<budget:token_budget>200000</budget:token_budget>
```